**Q: I saved my Zoom App's refresh token at install. I can reuse that same one every time the access token runs out, can't I?**

You can't. The Zoom Apps SDK OAuth reference in the partner-built Zoom plugin (Anthropic's knowledge-work-plugins repository) notes that refresh tokens are single-use and that each refresh returns a new `refresh_token`, so the next refresh needs the newest one. Access tokens expire in 1 hour. To renew, post to the token endpoint with the Basic client-credentials header:

```javascript
const response = await axios.post('https://zoom.us/oauth/token', null, {
  params: {
    grant_type: 'refresh_token',
    refresh_token: refreshToken
  },
  headers: {
    'Authorization': 'Basic ' + Buffer.from(
      `${process.env.ZOOM_APP_CLIENT_ID}:${process.env.ZOOM_APP_CLIENT_SECRET}`
    ).toString('base64')
  }
});
```